The choice of cloud didn't limit which of Anthropic's two December 21, 2026 models a team could pick, because both had the same list of platforms. Besides the Claude API, that list held Claude in Microsoft Foundry, Claude Platform on AWS, Amazon Bedrock (`bedrock-runtime`), and the Anthropic managed and Google managed forms of Claude Models on Google Cloud. The two models were Claude Sonnet 5.6 and Claude Opus 5.6, and the latter has a data retention requirement that cloud users should verify.